**Q: Installed `bedrock-agentcore` for the Long-Horizon Coding Agent demo, and `agentcore` crashes on import. My install or the package?**

According to LEARNINGS.md in anthropics/riv2025-long-horizon-coding-agent-demo, the package was at fault. When the project was deployed to a new AWS account, this command installed the SDK package:

```bash
pip install bedrock-agentcore
```

The package registered an `agentcore` command-line entrypoint that pointed at `bedrock_agentcore.cli`, a module that did not exist. Running the CLI therefore failed with:

```
ModuleNotFoundError: No module named 'bedrock_agentcore.cli'
```

The workaround recorded in LEARNINGS.md was to skip that CLI and use the AWS CLI's `aws bedrock-agentcore-control` commands for runtime management. The repository is archived and no longer maintained, so this report reflects the package as it behaved during that deployment.